Inside `auth`, the `refresh` block of a Claude Managed Agents (beta) `mcp_oauth` vault credential is a sibling of `type`, `mcp_server_url`, `access_token` and `expires_at`. It holds the values Anthropic uses to renew the access token automatically. The example below is for Notion's MCP server with a public OAuth client, so `token_endpoint_auth` has type `none`:

```json
"auth": {
  "type": "mcp_oauth",
  "mcp_server_url": "https://mcp.notion.com/mcp",
  "access_token": "<current access token>",
  "expires_at": "2026-04-02T14:00:00Z",
  "refresh": {
    "refresh_token": "<refresh token>",
    "client_id": "<your OAuth client_id>",
    "token_endpoint": "https://api.notion.com/v1/oauth/token",
    "token_endpoint_auth": { "type": "none" }
  }
}
```